Shortcut, the AI-powered spreadsheet tool from Fundamental Research Labs, saves its users multiple hours per day by their own account. Anthropic's case study of the lab says users reported these savings on tasks such as financial model buildouts, data extraction, and formula auditing. The claim is user-reported, and the case study lists it among the lab's results with Claude.